Halfway through a codebase cleanup, a developer at a board-game rules app is deleting every fixed reasoning allowance from the Claude requests. One service, which settles rules disputes, runs on Claude Haiku 4.5. That one should be left as it is.

Claude Haiku 4.5 and Claude Opus 4.5 have only extended thinking, which sets a fixed thinking budget with `budget_tokens`. Adaptive thinking, where Claude thinks when the request calls for it, isn't available on them. The Python SDK request keeps its budget:

```python
client = anthropic.Anthropic()

response = client.messages.create(
    model="claude-haiku-4-5-20251001",
    max_tokens=16000,
    thinking={"type": "enabled", "budget_tokens": 10000},
    messages=[{"role": "user", "content": "Can a captured piece block on the turn it returns?"}],
)
```

Keep `budget_tokens` until the service moves to a model with adaptive thinking. Extended thinking is a deprecated setting for earlier models, and Claude Opus 4.5 is itself a deprecated model.